# Migration checklist: adding `thread` to an app that relies on server-side fallbacks

Use this list when an application on the Claude API already sends server-side `fallbacks` and is about to adopt message threads. Threads are in beta (header `message-threads-2026-08-12` on every request). They let the Messages API hold a conversation briefly, so that continue requests send only new messages.

- [ ] **Decide on `fallbacks` once per thread.** Code that attaches the field to some turns only must change. The field goes on all requests of a thread or on none, and adding or dropping it midway yields a 400 `thread_fingerprint_mismatch`. A different value from one request to the next is fine.

- [ ] **Check which model the thread runs on.** On a Claude Opus 5.6 or Claude Sonnet 5.6 thread, the API might skip the fallback models, raise no error, and return the refusal. If the fallback models must be tried, send the full conversation without a thread. Where a tool runner uses a thread, turn the thread off.

- [ ] **Add a branch for `stop_reason: "refusal"`.** A thread should not be continued after a refusal. Open a new one and either omit the turn that caused the refusal or rephrase it. The SDK's thread helper already behaves this way, while a hand-written loop needs the branch.

- [ ] **Choose a model policy for the turns after a fallback.** A `fallback_message` entry in `usage.iterations` shows that a fallback model wrote the response, and a thread keeps one model, so the next request is a new create request. To remain on the fallback model, set `model` in that request to the model in the `fallback_message` entry and leave `fallbacks` out.